Who made a Security posture attestation? Claude's Compliance API answers with a user ID, where the endpoint returns one, and only for a Compliance Access Key that holds two scopes. One is `read:compliance_user_data`, which is also required for user listings and group membership. The other reads the Security posture itself (current results of most security controls, with the attestations shown in the response), the effective settings of organizations under the Claude Enterprise parent, and organization names, types, roles, and groups. That second scope is `read:compliance_org_data`.